The hard recency cutoffs of the discover-brand skill in Tribe AI's Brand Voice plugin take effect only at the deep-fetch stage, which is Phase 3. They exist to prevent stale content from polluting discovery and work in addition to soft recency scoring. Every source is still collected during broad discovery (Phase 1) and triage (Phase 2); the cutoffs only filter which of them get fully retrieved and analyzed.